`DISABLE_TELEMETRY` closes a gap in Claude apps gateway deployments. Claude Code turns off its Anthropic-bound client analytics when a session signs in to a Claude apps gateway, Anthropic's self-hosted gateway, but that does not cover the startup analytics before sign-in. Administrators who want those off too deliver `DISABLE_TELEMETRY` in the client-side managed settings on each device.